The name of your server's Kubernetes Deployment decides one required Helm value when you move self-hosted Claude Managed Agents from 0.15.0 or earlier to a newer release. A Deployment called `cma-server` takes `false`. One called `cma-onprem` takes `true`, and you then write commands with the earlier object names. The value goes in the server values file under `earlierNames`, which `helm upgrade` needs and which stays in place for future upgrades.

```yaml
# For a server Deployment named cma-server
earlierNames: false
```